`render_all.sh`, the render script of the k12-lesson-differentiation skill in Anthropic's anthropics/k12-teacher-skills repository, writes four Word files in one invocation:

```bash
bash scripts/render_all.sh differentiation.json "$OUTPUT_DIR"
```

The files are `$OUTPUT_DIR/teacher_plan.docx`, `$OUTPUT_DIR/worksheet_group_a.docx`, `$OUTPUT_DIR/worksheet_group_b.docx` and `$OUTPUT_DIR/worksheet_group_c.docx`. The same run also writes working files, namely `.html` files and `differentiation.json`. `$OUTPUT_DIR` is the output directory given as the script's second argument.